A marketing operations specialist manages the web addresses that give people a way into her company's virtual expo, and she wants to make new ones and retire old ones from code. The Zoom Events API calls these event access links and groups five operations under its Event Access tag, as recorded in the partner-built Zoom plugin in Anthropic's knowledge-work-plugins repository:

```
GET    /zoom_events/events/{eventId}/access_links                 getEventAccessLinks
POST   /zoom_events/events/{eventId}/access_links                 createEventAccessLink
GET    /zoom_events/events/{eventId}/access_links/{accessLinkId}  GetEventAccessLink
PATCH  /zoom_events/events/{eventId}/access_links/{accessLinkId}  updateEventAccess
DELETE /zoom_events/events/{eventId}/access_links/{accessLinkId}  deleteEventAccessLink
```

Listing and creating happen on the `access_links` path. Reading, updating and deleting one link require its `{accessLinkId}`. Two operation IDs are easy to confuse: `getEventAccessLinks`, lowercase and plural, lists the links, while `GetEventAccessLink`, capitalized and singular, reads one.